Each time the engineer behind a film subtitle translation service reorganizes her test folders, her hand-written HTML report script breaks. The script reads the results and draws the tables in the same code, so a renamed folder means editing the display logic too.

The hillclimb eval report tooling in the `claude-api` skill separates those two jobs. An adapter reads the run directory in whatever layout it has. A renderer produces `report.html`. The single handoff between them is `state.json`, a JSON file defined by the hillclimb state schema v2.

The renderer works from `state.json` and not from her folders, so a new layout is a matter for the adapter alone. She can use the built-in adapter, which is forgiving about on-disk input, or write a custom one. Either way, the adapter's output has to include the required `metrics`, `variants` and `examples` arrays.